**Security review question: what can our application-level checks not see when Claude drives a browser through the SDK?**

With the browser toolset in the Anthropic Python and TypeScript SDKs (beta), each application-level check has a blind spot. Request interception, where your driver inspects requests in a hook before they go out, can't see every request the browser makes. The URL policy, the function the SDK calls on each `navigate` URL, doesn't see where a hostname resolves.

An egress policy, a set of outbound rules enforced by the container's network, covers both of those gaps. Note one limit for your review: rules enforced outside the browser's container don't see loopback traffic inside it, so they can't stop a page from reaching what listens there.